Birdwatchers upload sightings by the tens of thousands to a community app. When someone asks for the five most reported species this spring, the sightings tool returns every record, and all of it lands in Claude's context window, the text the model has to read and reason over.

Large data processing like this is a good match for programmatic tool calling on the Claude API. Claude writes Python that calls the sightings tool from a sandboxed code execution container. The tool's results go to that running code and are not loaded into the context window. The code can filter by season and aggregate by species first, and Claude then receives only the final output.

The developer adds the code execution tool at `code_execution_20260120` or later, sets `"allowed_callers": ["code_execution_20260120"]` on the sightings tool, and chooses a supported model such as `claude-opus-4-8`.